**Q: I'm logged in to Claude Code with my Max plan, so my subscription always gets used, right? I do have an old API key exported in my shell, but I assumed the login wins.**

The login doesn't win. When `ANTHROPIC_API_KEY` is set, Claude Code sends it as the `X-Api-Key` header and uses it in place of a Claude Pro, Max, Ultra, Team, or Enterprise subscription, even while you are logged in.

How it takes over depends on the mode. In non-interactive mode (`-p`), the key is always used when it is present. In interactive mode, Claude Code prompts you once to approve the key before it overrides your subscription.

To go back to your Max subscription, remove the variable and launch `claude` again:

```bash
unset ANTHROPIC_API_KEY
claude
```